**`kms:GenerateDataKey` and `s3:PutObject` for responses**

`kms:GenerateDataKey` on the bucket's key, together with `s3:PutObject` on `review-responses/*`, lets your team write Safety Case responses to a customer-owned S3 bucket for Enterprise Frontier Safeguards (EFS, in beta). Add both to your users' IAM policies on top of the read permissions. Each response should be written with the bucket's default encryption, since Anthropic can't read one under another KMS key.